**`--mcp-config` in the Claude Code GitHub Action**

`--mcp-config` is a Claude Code CLI argument whose value is the path to an MCP configuration. In Claude Code GitHub Actions it goes inside `claude_args`, the input of the `anthropics/claude-code-action` step that passes CLI arguments to Claude Code. It can stand alone or share the string with other arguments such as `--max-turns` and `--model`.

```yaml
claude_args: "--mcp-config /path/to/config.json"
```